`/account-research` is a skill that ships with the Sales plugin for Claude Cowork. It researches a company or a person and returns actionable sales intel. The skill comes already structured to pull CRM history, public signals and notes into a single page. If an admin manages plugins and the Sales plugin isn't available yet, a plain prompt asking for an account brief works in its place.